A wedding-seating planner asks Claude to arrange 140 guests, and the result puts two feuding cousins together. The feud was never mentioned in the prompt. The developer wonders whether more reasoning would have caught it.

Thinking on Claude Platform gives Claude room to work before it answers. Claude restates the problem, tests approaches, checks results and drops paths that don't hold up, and then it writes the answer from that work. For a seating chart, that could mean trying an arrangement, noticing that a table is over capacity and trying another.

Thinking adds no facts, though. Claude still works from the prompt, tool results and its training, so a family feud that appears in none of them stays unknown. The fix is to put the conflict in the prompt or supply it through a tool result, and let thinking handle the arranging.